An average grade that climbed from a C to a B, and 2,000 student questions answered every week, are the figures reported for one social sciences professor's AI teaching assistant. The university is not named in Anthropic's case study, which presents the grade increase as following from that support. The assistant was the professor's digital twin, built with Claude in Amazon Bedrock by Praxis AI.